**Q: Claude Code marketplace entry with `"source": "./plugins/../shared/formatter"` won't validate. A teammate's backslash path gets refused on my Mac too. Why?**

Both paths break a rule for relative plugin paths in `marketplace.json`. A relative path that contains `..` fails validation, so write the route down from the marketplace root (the directory containing `.claude-plugin/`) with no parent-directory steps:

```json
{ "name": "formatter", "source": "./shared/formatter" }
```

Your teammate's entry hits a separate check. On macOS and Linux, Claude Code refuses an entry path that has a backslash anywhere after the leading `./`. Replacing each backslash with a forward slash fixes it, as in `./plugins/formatter`.